A docketing paralegal at a cosmetics company spends every Monday combing through the list of the firm's registrations to work out which ones come due next. She would like that report to arrive on its own, with the deadlines already in order.

IP Legal, an intellectual property (IP) plugin listed in the Claude marketplace, includes `ip-renewal-watcher` for this job. It is a scheduled agent, meaning that it runs on a timetable, and by default it runs weekly. On each run it reads the IP portfolio register, computes what is due, and posts a ranked deadline report. The report goes to the channel named in the plugin's configuration.

For the paralegal, this means the agent works from the IP portfolio register, and her team reads the ranked report in the configured channel each week. The agent supports one of the plugin's stated purposes, tracking registrations and renewal deadlines.